**Q: We already run Kubernetes. Can the self-hosted sandboxes for Claude Managed Agents live there, and what does that look like?**

Yes. The self-hosted sandboxes of Claude Managed Agents (CMA) can run on a Kubernetes cluster. Each session gets its own pod, and that pod runs under gVisor, a sandboxed runtime. The pods are managed by the Agent Sandbox controller, the project at `kubernetes-sigs/agent-sandbox` on GitHub, which creates every sandbox pod in the cluster. Your cluster therefore needs nodes that can run gVisor, that controller, and a CNI that enforces NetworkPolicy. GKE provides the controller as an add-on, while EKS and other clusters use the upstream release. The sandboxes themselves install with the Helm chart `cma-sandboxes`.